The `claude-code-fixed` copy of the agent helper is a second location from which a Code session in Claude Desktop on third-party (3P) on macOS can start the helper, the signed binary that runs chats, tasks, and Code sessions. If security software blocks the copy, one Code session can fail to start. Claude Desktop then starts the helper from its regular `claude-code` path until the user restarts the app. If the copy is still blocked at the app's next check, Claude Desktop uses no copy for 90 days, even if the folder is allowed in that time.